A gap in connectivity during every rollout is the price of one Helm option in the Claude Enterprise MCP tunnel stack when only one replica runs. The old pod is stopped first, so nothing connects the cluster until the replacement does, and a replacement that fails to connect leaves the cluster down. That order is meant for installs that have to run at the tunnel client limit. The option is `strategy`, merged into the existing `gateway` key of `values.yaml`:

```yaml
gateway:
  strategy:
    type: RollingUpdate
    rollingUpdate: {maxSurge: 0, maxUnavailable: 1}
```

Apply the change after saving the file.